**Q: A colleague reported the infringing page to me and I haven't opened it myself. Does that matter for the good-faith belief in the ip-legal takedown skill?**

It matters. The good-faith-belief step in this skill from Anthropic's claude-for-legal repository checks four things before a DMCA notice is drafted. The sender must have confirmed that the work is theirs, or that an exclusive license gives them takedown authority. They must have confirmed the use is unlicensed, with no prior deal, implied license or Creative Commons grant covering it. They must have considered fair use. And they must have reviewed the accused content directly, not just a report about it. Four yeses make the belief colorable. A no on any one, like yours on the last, means pause.